"Shall I continue with the next part?" is a kind of interruption Claude Sonnet 5.5 sometimes makes on agentic coding tasks at `low` and `medium` effort, along with plan confirmations and questions it could resolve alone. Try raising effort before anything else. The other option is a keep-working system prompt, which makes sessions run longer and cost more and does not substitute for the developer's rules about risky or irreversible actions, so those rules remain:

```text
Keep working until everything the user asked for is done, and only stop to ask when you can't go on without the user or before a risky step.

When the work the user asked for is done and checked, stop and report. Don't add features, tests, files, docs, or refactors that weren't asked for. If you think one would help, mention it at the end instead of doing it.
```